Staying within budget while keeping flexibility for essential projects is the goal behind the spending limits on Claude business plans. An admin can place a limit on the organization as a whole and can also place limits on individual users. Anthropic announced this capability on August 20, 2025 under the name granular spend controls.